**Q: What does `auto` treat as "what I asked for" in a multiagent session?**

In a Claude Managed Agents multiagent session (beta, `managed-agents-2026-04-01`), a coordinator agent delegates work to subagents, each running in its own thread. Under the `auto` tool permission policy, where the server can deny a tool call or pause it for your approval, your intent comes only from what your client sends on the primary thread. Two things qualify: the text of your `user.message` events, and the description in a `user.define_outcome` event. If you want an action recognized as something you asked for, state it in one of those two places. Other text in the session does not carry that status.